Two records puzzle the developer of a music festival's crew portal. A stagehand on an outside agency's email domain has a device enrollment from October 2026, but a similar enrollment from later in the year is nowhere to be found.

Device enrollments (`trusted_device_enrolled`) are account-level activities in the Compliance API Activity Feed, tied to a member's account with a `null` `organization_id`. The feed records them only for members on domains that the parent organization has verified. Until about 17:00 UTC on November 13, 2026, it could also record them for members on other domains, and those earlier activities stay in the feed. That explains why the October record exists.

The portal treats that time as a boundary for unverified domains. It also expects placeholders in the older records, such as `0.0.0.0` for `ip_address` and `UNKNOWN` for `user_agent`.